**Where the members and the cursor are in the response**

Code that parses a workspace's service account listing from the Claude API reads two things: the memberships on the current page and a marker for continuing. The continuation marker is `next_page`, which holds a string cursor or null. The memberships arrive in the `data` array, and the type of each element is `BetaServiceAccountWorkspaceMember`. This is the response shape of the beta endpoint List Service Account Workspace Members (`GET /v1/organizations/workspaces/{workspace_id}/service_accounts`).